Not every lapsed customer needs a discount to come back. For a low-value, one-time buyer, one low-cost offer and nothing further usually works. A timely reminder is enough for a mid-value customer of a seasonal business. High-value customers get personal attention: an owner's note naming the last job if they never complained, or a personal call with no upfront offer if they left a bad review, since the apology serves as the offer. This segmentation comes from the review-reputation skill in Anthropic's Small Business plugin.